Imagine that case 4 fails on Monday's eval run and passes on Tuesday's, while case 11 does the reverse, with the Claude app at the same reduced effort level both days. In a cost-reduction search this is the expected result. Shallower thinking goes wrong wherever a case's margin is thin, so no stable group of broken cases exists to point at. The effect is described as failures that move between runs at lowered effort.